**Choosing whether memory content appears in a Bedrock response**

Whether a returned `memory` or `memory_version` carries its `content` is something the caller can choose in the beta Claude API for memory stores on Amazon Bedrock. With no choice made, list, create, and update operations fall back to `basic`, while retrieve operations fall back to `full`. On the Retrieve a Memory Version endpoint, which returns a single recorded change to a memory, the setting behind this behavior is the optional `view` query parameter, whose type is `BetaManagedAgentsMemoryView`.